Designing a database table is the first job for an intern at a company that makes a workplace-safety quiz generator. The table should record each time the Claude API turns a request down. Her draft has a timestamp and a yes-or-no column, and her mentor asks whether the API offers more than that.

It does. Such a response is called a refusal, and Claude Platform describes it by the fields it contains and by when it arrives. A refusal also has a refusal category, and each value of that category covers a defined scope.

The intern can build the table around those three aspects. She reads the list of refusal fields to decide which to store, checks when a refusal arrives so that her code looks for it at the right moment, and adds a column for the category value, with a lookup note on what each value covers.